# Worked example: a 12-minute MCP tool under a five-minute limit

A company runs an MCP server named `rooms` for booking its 12 meeting rooms, and each room has a tablet by the door. The developers add a tool, `install_on_tablets`, so that Claude Code can put new software on the tablets one at a time. One installation takes about a minute, and the full job takes about 12. Claude Code connects to the server at a URL, so its default idle timeout, the longest it waits in silence, is five minutes.

**Without progress updates.** The tool says nothing while it works. At five minutes Claude Code ends the call, and Claude sees:

```plaintext
MCP server "rooms" tool "install_on_tablets" sent no response or progress for 300s; aborting.
```

Those 300 seconds are the five-minute limit.

**With progress updates.** Using the MCP Python SDK, the developers make the tool send a short status message after each tablet. The `install` function is their own code.

```python
from mcp.server.mcpserver import Context

@mcp.tool()
async def install_on_tablets(version: str, ctx: Context) -> str:
    """Install a software version on all 12 tablets."""
    for tablet in range(1, 13):  # tablets 1 to 12
        await install(version, tablet)  # takes about a minute
        await ctx.report_progress(tablet)  # send a progress update
    return "All 12 tablets have the new version."
```

Now a message reaches Claude Code roughly every minute and restarts the five-minute wait. The call lasts 12 minutes and succeeds, because the idle timeout measures only the time since the last update and ignores total running time.

A one-minute rhythm also meets the general advice of spacing updates well under five minutes apart. Five minutes is the shorter of Claude Code's two defaults (stdio allows 30), so the same code avoids the timeout over HTTP and over stdio.